**Sandbox won't start on Ubuntu. How do I tell whether AppArmor is the cause?**

Run `/sandbox` in Claude Code or read the sandbox warning at startup. Claude Code 2.1.310 (October 23, 2026) improved both on Linux. When Ubuntu's AppArmor restriction on user namespaces keeps bubblewrap from starting the sandbox, the `/sandbox` command and the startup warning name that restriction and explain how to lift it. Follow the steps they give. On a version older than 2.1.310 the messages lack this improvement, so check your install with `claude --version`.